**Vendor AI Reviewer**

The Vendor AI Reviewer is an agent in the `ai-governance-legal` plugin of Anthropic's Claude for Legal repository. It reviews vendor AI terms on four points: training-on-data, liability, model-change and policy gaps. The review it returns is a draft for attorney review, not a legal conclusion. The command that runs it is:

```
/ai-governance-legal:vendor-ai-review
```